A bootcamp instructor, Wei, is preparing thirty laptops for a class on building Model Context Protocol (MCP) servers. His setup sheet has a blank line for "install the debugging tool", and he does not know which runtime versions to ask students to bring.

The MCP Inspector, the reference tool for testing and debugging MCP servers, lets him delete the install line. It runs directly through `npx`, and no installation is required. What it does need is a recent enough Node.js: 22.23.4+, 24.22.1+ or 26.12.1+. Wei puts those three minimums on the sheet, one for each release line, so that a student on Node.js 24 knows to have 24.22.1 or later.

With a suitable version in place, each student starts the browser client with one command:

```bash
npx @modelcontextprotocol/inspector
```